**Q: Is the Claude Cowork incident workflow only good for customer-facing postmortems?**

No. The approach used for a customer-facing incident review in Claude Cowork, where Claude drafts from the incident's record and you save the work as a skill, also covers three other documents:

- internal retros, your team's own look back at an incident
- status-page updates
- SLA-credit summaries, which deal with credits under a service-level agreement

Each of these can become its own skill, just as the customer review can be saved as `/incident-review`, and your team then runs that skill the same way each time.